# Troubleshooting: blocked by the Claude Enterprise IP allowlist

A Claude Enterprise organization can limit access to its covered apps to specific IP ranges. This IP allowlisting feature is in beta.

## Symptom: a 403 API error in Claude Code

```text
Your IP address isn't in this organization's allowed range.
```

The user is connecting from outside the list. Claude Code is covered when users sign in with their Claude account. Connect through a listed network.

## Symptom: a page titled "Your current network can't access this organization"

This is the web and desktop form of the same block. Typical causes are a phone on mobile data, home Wi-Fi, or a laptop off the VPN, and each stays blocked until it connects through a listed network.

## Symptom: an owner is blocked

Owners get no automatic exemption. If the organization gave owners the optional way back in, they can reach the allowlist settings, and only those settings.

## Symptom: Claude in Chrome or Cowork fails behind a proxy

Claude in Chrome, Cowork, Remote Tools, and work across apps in the Office add-ins connect through `bridge.claudeusercontent.com`. Check whether your proxy sends that host out through a different address from `claude.ai` and `api.anthropic.com`. If so, add that address to the list.

## Symptom: a blocked user still has some access

Several cases are expected:

- Signing in still works, as do other organizations and a personal account.
- Claude Design, Claude in Slack, and Claude Academy aren't covered.
- Artifacts that a user shared outside the organization are exempt.

The covered apps are Claude in a browser, the desktop and mobile apps, Claude Code, Claude in Chrome, the Office add-ins, Cowork, and Remote Tools, along with their connectors and other artifacts.